To keep startup responsive, Lindiwe moved the session join in her Windows webinar tool to a background thread. Her main thread still handles messages, yet no events arrive. The Zoom plugin for Claude lists this arrangement as a common mistake with the Zoom Video SDK:

```cpp
void WorkerThread() {
    sdk->joinSession(context);  // Callbacks tied to this thread
}

int main() {
    std::thread worker(WorkerThread);

    MSG msg;
    while (GetMessage(&msg, NULL, 0, 0)) {
        TranslateMessage(&msg);
        DispatchMessage(&msg);
    }
}
```

SDK callbacks on Windows are tied to the thread that called `joinSession()`. Here that is the worker, so a message loop on the main thread does nothing for them. The fix in the plugin's Windows troubleshooting guide is to run the message loop on the same thread that calls the SDK methods. Lindiwe has to put `joinSession()` and the loop on one thread.